**What does a Claude Code plugin actually contain?**

*Question:* I assumed a Claude Code plugin was just another name for an MCP server. A teammate says that's wrong. Which of us is right?

*Answer:* Your teammate is. Plugins add three kinds of things to Claude Code: skills, hooks, and MCP servers. An MCP (Model Context Protocol) server, which gives Claude access to external tools, databases and APIs, is only one item on that list, so the two terms aren't interchangeable. The Claude Code VS Code extension also handles them through separate commands. Typing `/plugins` in the prompt box opens the plugins dialog, where you install plugins, while `/mcp` opens the dialog for adding an MCP server directly.